Lucas is sketching an internal changelog page for his Claude Enterprise organization's Plugins and has been typing in names, dates and notes by hand. He wants to know what he could fill automatically.

List Plugin Versions (`GET /v1/organizations/plugins/{plugin_id}/versions`) in Anthropic's Plugins API returns one object per version. In Anthropic's example response, a version has `type` `"plugin_version"` and an `id` starting with `pluginver_`. An abridged item:

```json
{
  "id": "pluginver_01KaZmQpRsTuVwXyZ2b4c6d8",
  "display_name": "Code Review Helper",
  "manifest_version": "1.2.0",
  "release_notes": "Adds a review checklist for database migrations.",
  "type": "plugin_version"
}
```

The example also shows `created_at`, `created_by`, `description`, `plugin_id` and `reach`. Its `components` array lists entries with `name`, `description` and `type`, such as `"skill"`, and `content_scan` holds `assessment`, `reason` and `status`. Lucas can take each changelog heading from `display_name` and `manifest_version`, the date from `created_at` and the body from `release_notes`.